Enterprise Frontier Safeguards, or EFS, brings Zero Data Retention (ZDR) to Claude's most capable models, with Claude Fable 5.2 as one example. It is in beta and limited to eligible organizations. Two things define how it handles data. First, Anthropic does not retain the organization's prompts and responses. Second, Sealed Safety Data, an encrypted record of prompts, responses, and model reasoning, gets written to a storage bucket that belongs to the organization rather than to Anthropic.